The debug panel of a museum tour builder has a box labeled "why this route," and it stays blank. The app runs on Claude Opus 5.5 (`claude-opus-5-5`), and its responses do contain a block of type `thinking`, but with nothing inside.

That is the default. The `display` field of the Messages API `thinking` parameter sets what each `thinking` block returns. On Claude 4.7 and later models and Claude Mythos Preview it defaults to `"omitted"`, which leaves the block's `thinking` field empty. Asking for `"summarized"` fills the field with a summary of the thinking. In the Python SDK:

```python
response = client.messages.create(
    model="claude-opus-5-5",
    max_tokens=16000,
    thinking={"type": "adaptive", "display": "summarized"},
    messages=[{"role": "user", "content": "Order these 12 galleries for a 90-minute visit."}],
)
```

If the developer keeps the default on other screens, the empty blocks still have to be passed back to the API.